# How to Configure the Environment for the Zoom Plugin's Rivet Starter

The getting-started pattern for Zoom Rivet, part of the Zoom plugin in Anthropic's knowledge-work-plugins repository, draws its `TeamChatClient` settings from environment variables. `TeamChatClient` is the Rivet client for Zoom Team Chat. Its constructor call looks like this:

```javascript
const teamchatClient = new TeamChatClient({
  clientId: process.env.RIVET_CLIENT_ID,
  clientSecret: process.env.RIVET_CLIENT_SECRET,
  webhooksSecretToken: process.env.RIVET_WEBHOOK_SECRET_TOKEN,
  installerOptions: {
    redirectUri: process.env.RIVET_REDIRECT_URI,
    stateStore: process.env.RIVET_STATE_STORE_SECRET,
  },
  port: Number(process.env.RIVET_PORT || 8080),
});
```

1. **Set the three top-level credential variables.** `RIVET_CLIENT_ID` supplies `clientId`, `RIVET_CLIENT_SECRET` supplies `clientSecret`, and `RIVET_WEBHOOK_SECRET_TOKEN` supplies `webhooksSecretToken`. These three sit beside the two remaining options, `installerOptions` and `port`.

2. **Set the two OAuth installation variables.** The nested `installerOptions` object is where the pattern configures OAuth installation. Its `redirectUri` field comes from `RIVET_REDIRECT_URI`, and its `stateStore` field comes from `RIVET_STATE_STORE_SECRET`.

3. **Decide whether to override the port.** `RIVET_PORT` is optional. When it is absent, the expression `Number(process.env.RIVET_PORT || 8080)` falls back to 8080, and when it is present its value is converted to a number and used instead.

4. **Align the Marketplace OAuth redirect.** The pattern's required Marketplace wiring calls for an exact match between the OAuth redirect URI and `installerOptions.redirectUri` plus the callback path behavior. Compare the value placed in `RIVET_REDIRECT_URI` against that rule.

5. **Include the scopes.** The same wiring list requires every scope needed by the app's `endpoints.*` calls, which are the calls made through Rivet's typed API wrappers on the client.